Phrases such as "zcc", "zoom contact center", "zoom contact center app" and "contact center sdk" name the product. Others name topics within it: "engagement context", "engagement status", "campaign sdk" and "scheduled callback". Two more, "getengagementcontext" and "onengagementstatuschange", are written as single lowercase words. All ten appear in the `triggers` list of one skill in the Zoom plugin in anthropics/knowledge-work-plugins, the Zoom Contact Center reference skill `build-zoom-contact-center-app`.